Some inputs lack a value that a Claude structured outputs schema asks for, such as a record with no phone number. To keep values from being lost, whichever model is used, list the property in `required` and let it be `null`, for example with `"type": ["string", "null"]`. One cost applies to Claude 5.5 and earlier models: there, properties permitting `null` are counted against the union type limit.